**Q: I've built plenty of Android apps but never one with Zoom video. Where in my code should the calls to Zoom's Video SDK live?**

Put them in a session controller or a ViewModel. The partner-built Zoom plugin in Anthropic's knowledge-work-plugins repository gives this advice in the Android design guidance of its Video SDK skill: "Keep SDK calls in a session controller or ViewModel boundary." In the plugin's architecture, that boundary is the Session ViewModel/Controller, the component that sits between the Android UI layer and the Zoom Video SDK. Your UI calls the controller, and the controller makes the calls to the SDK. The same controller is also the component that talks to the Token API.